A graduate student lines up his Visium slide with an annotated single-cell dataset and finds that almost no genes appear in both. He is preparing data for DestVI, the scvi-tools method that estimates cell type proportions per spot and requires gene overlap between the reference and the spatial data. The count came from this step:

```python
common_genes = adata_sc.var_names.intersection(adata_spatial.var_names)
print(f"Common genes: {len(common_genes)}")
```

The spatial deconvolution guide in the scvi-tools skill of Anthropic's bio-research plugin attributes few common genes to different gene naming. The intersection compares names, so a gene listed by its Ensembl ID in one dataset and by its gene symbol in the other is not counted as shared. The fix the guide gives is to convert gene names between Ensembl IDs and symbols. Once both datasets use the same scheme, he can recompute the intersection and subset both objects to `common_genes`.